**Reading an Advisor Tool Request in Go, Field by Field**

An advisor tool request on the Claude API names two models, and the position of each name sets its role. The request below uses the Anthropic Go SDK.

```go
response, err := client.Beta.Messages.New(ctx, anthropic.BetaMessageNewParams{
    Model:     "claude-sonnet-5-6", // executor
    MaxTokens: 4096,
    Tools: []anthropic.BetaToolUnionParam{
        {OfAdvisorTool20260301: &anthropic.BetaAdvisorTool20260301Param{
            Model: "claude-opus-5-6", // advisor
        }},
    },
    Messages: []anthropic.BetaMessageParam{
        anthropic.NewBetaUserMessage(anthropic.NewBetaTextBlock("Plan the steps for splitting this package in two")),
    },
    Betas: []anthropic.AnthropicBeta{anthropic.AnthropicBetaAdvisorTool2026_03_01},
})
```

**`client.Beta.Messages.New`.** The advisor tool is in beta, so the call goes through the beta client and takes `anthropic.BetaMessageNewParams`.

**Top-level `Model`.** This is the executor, the model the request itself is addressed to. Here it is `claude-sonnet-5-6`.

**`OfAdvisorTool20260301`.** This member of `anthropic.BetaToolUnionParam` holds a pointer to `anthropic.BetaAdvisorTool20260301Param`. No Go handler accompanies it. The tool runs server-side, so the client never sends a `tool_result` back for it.

**The inner `Model`.** Although it shares its name with the outer field, this one selects the advisor, `claude-opus-5-6` in the example. The two values are constrained together: the advisor must be greater than or equal to (>=) the executor. A pair that breaks the rule returns a 400 error, so recheck the pairing whenever either value changes.

**`Betas`.** Declaring the tool is one half of the setup, and the beta flag is the other. The required constant is `anthropic.AnthropicBetaAdvisorTool2026_03_01`. Note that the constant separates its date with underscores, while the tool's type and union field write the same date as `20260301`.